FFmpeg is the post-processing tool that the recording bot in the Zoom plugin's Meeting SDK Linux guide uses to merge its two raw files, `video.yuv` and `audio.pcm`, into `output.mp4`. The command reads the video as 1280x720 `yuv420p` raw frames and the audio as `s16le` (16-bit little-endian PCM) at 32 kHz with one channel. It encodes the video with libx264 and the audio as AAC.

```
ffmpeg -video_size 1280x720 -pixel_format yuv420p -f rawvideo -i video.yuv -f s16le -ar 32000 -ac 1 -i audio.pcm -c:v libx264 -c:a aac -shortest output.mp4
```